**Reusing a key another team made for Claude CMEK. Which values go in the labeling command, and do I still run the "create key" steps afterward?**

Everything except your Anthropic organization ID is in the Google Cloud KMS key's full resource name. Take this example:

```text
projects/acme-prod/locations/us-east5/keyRings/shared-ring/cryptoKeys/claude-key
```

It gives you the project ID, location, key ring name and key name:

```bash
gcloud kms keys update claude-key \
  --project=acme-prod \
  --location=us-east5 \
  --keyring=shared-ring \
  --update-labels=anthropic-org-<ORGANIZATION_UUID>=true
```

Fill in the organization ID in lowercase. Once the label is on, skip key creation. The next task in the customer-managed encryption keys (CMEK) setup is granting access to Anthropic's service account, `anthropic-cmek-client-us@gcp-anthropic-cmek-clients.iam.gserviceaccount.com`, which needs `roles/cloudkms.cryptoKeyEncrypterDecrypter` and `roles/cloudkms.viewer` on the key.